A first-year analyst wrote on a slide that the target has "a lot of growth", has "pretty good margins" and is "getting bigger". His reviewer circled all three phrases and asked for investment banking (IB) wording.

Replacements for each appear in the IB Terminology Reference, a file in the ib-check-deck skill of the pitch-agent plugin in Anthropic's anthropics/financial-services repository. "A lot of growth" becomes "significant growth" or "X% growth". "Pretty good margins" becomes "attractive margins" or "margins of X%". "Getting bigger" becomes "pursuing growth" or "expanding operations". In the two options that contain X, the analyst fills in the actual percentage, so where he has the figure he can state it; the other options work without a number.